**Q: What's on an `agent.custom_tool_use` event, and what should I branch on?**

I'm writing my own event loop for Claude Managed Agents in TypeScript and want the field list before I design the dispatcher.

**A:** Your loop reads four fields. `id` identifies the call for your replies, `name` says which tool, `input` holds the arguments, and `evaluated_permission` holds the permission outcome. Branch on that last one before you dispatch by name:

```typescript
if (event.type === "agent.custom_tool_use") {
  switch (event.evaluated_permission) {
    case "allow":
      // run the tool, send user.custom_tool_result
      break;
    case "ask":
      // send user.tool_confirmation; run the tool only if approved
      break;
  }
  // deny: do nothing, the server answers the call
}
```

Permission policies on custom tools first appeared in `@anthropic-ai/sdk` 1.19.0, so use that version or a later one.